**Q: Suppose I propose a spec change through the Skills Over MCP group. Who has to sign off, and is it harder if the change breaks things?**

The approval path in the Skills Over MCP Working Group (WG) of the Model Context Protocol (MCP) depends on the kind of decision:

- **Technical design within scope** is settled by WG consensus.
- **Additive spec changes** need WG consensus first, followed by Core Maintainer approval.
- **Breaking or fundamental spec changes** need WG consensus, then Core Maintainer approval plus wider review.

So yes, a breaking change faces a higher bar, because wider review is added. Consensus inside the working group is enough only for in-scope technical design; even a purely additive spec change goes to the Core Maintainers afterward.